The rollout plan template and the IT helpdesk cheat sheet are the two pieces of the Claude Enterprise end-user rollout kit that aren't addressed to all employees. Admins and IT use the rollout plan template when they plan the pilot and the org-wide rollout of unified Claude, the experience that joins chat and Cowork. The cheat sheet is written for the organization's internal support team and is meant to be used before the pilot starts.